Specific detail makes a small-business web page effective, and that same need for detail brings steady pressure to plug holes with numbers that merely sound right. Rewriting a page does not license making things up, so Claude is instructed to leave out any fact the business owner has not confirmed. This honesty rule is stated in content_rewrite.md, the page-writing reference of the seo-ai-visibility skill in Anthropic's small-business plugin.